**Revenue & Segment Breakdown in the S&P Global IB/M&A tear sheet**

The Revenue & Segment Breakdown shows revenue by business unit or product line in the investment banking / M&A tear sheet of S&P Global's tear-sheet skill. It is a table with four columns: Segment, Revenue ($M), % of Total and YoY (year-over-year) Growth. If segment data isn't available, Claude is told to replace the table with 2-3 sentences that describe the revenue mix qualitatively. The skill's reason is that a blank table looks broken, whereas a qualitative description still conveys useful information.